A server author named Beatriz notices that two AI applications treat her published workflow instructions differently. Frustrated, she drafts a request asking the Model Context Protocol (MCP) group in charge to force every client to behave the same way.

The Skills Over MCP Working Group is the right group for agent skills, the rich, structured instructions for agent workflows delivered through MCP, but it cannot grant that request. Client implementation mandates are out of its scope: the group can document patterns, and it cannot require specific client behavior. What Beatriz can reasonably ask for is a documented pattern describing how clients might handle her case. Interoperability and implementation support are part of the group's current focus, and proposals and implementation work are tracked in the issues of the modelcontextprotocol/ext-skills repository on GitHub.